**What comes back when listing Claude Tag Slack workspaces succeeds?**

*I wrote my parser expecting a bare JSON array of workspaces. Is that what List Slack Workspaces returns?*

No, the top level is an object. An HTTP 200 response from the beta Claude API method `GET /v1/organizations/claude_tag/slack_workspaces` has two members: `data`, the array of workspace objects, and `next_page`, a cursor for the following page that is null on the last one. Each entry in `data` holds:

- `id`, the workspace's identifier
- `created_at` and `updated_at`, both timestamps
- `settings`, the workspace's Claude Tag settings
- `slack`, an object with Slack's own `workspace_id`
- `sources`, the settings level behind each setting
- `type`, which is `"slack_workspace"`

Point your parser at `data` and loop over that.